**Briefing: using `privacy-legal` in a multi-client practice**

**Subject.** The `privacy-legal` plugin in Anthropic's Claude for Legal repository, and what applies when it is used for more than one client.

**Intended users.** The plugin lists four roles. Privacy counsel use it for data processing agreement (DPA) review, privacy impact assessment (PIA) sign-off and regulatory gap analysis. Privacy program managers use it for handling data subject access requests (DSARs), PIA intake and vendor privacy review. Product counsel generate PIAs for launches, and support or CS staff give first-line DSAR responses, with escalation.

**Matter separation.** One command is reserved for multi-client private practice only:

```
/privacy-legal:matter-workspace
```

Its options are new, list, switch, close and none. Each client or matter is isolated in its own workspace so that context does not leak from one to another.

**Agreements in either direction.** `/privacy-legal:dpa-review [file]` works for both the processor and the controller position and auto-detects which one applies. The same skill handles customer DPAs and vendor DPAs. The review goes term by term against the team's playbook, and the output contains proposed redlines and a policy consistency check.

**Safeguards stated in the README.**
- Citations are tagged by origin, which shows the reviewer which came from a research tool and which need checking.
- Privilege markers are applied conservatively so that nothing is waived by accident.
- Filing, sending and executing count as consequential actions and require explicit confirmation.